**How to write the opening of an Anthropic Cookbook**

The cookbook-audit skill, kept in the anthropics/claude-cookbooks repository for reviewing notebooks against a rubric, marks both the Introduction and the Prerequisites & Setup section as required. These steps produce an opening that meets its rules.

1. **Open with the problem.** Write a problem hook of 1-2 sentences. The skill's example of a good lead is "Your team spends hours triaging CI failures...". Its example of what to avoid is "We will build a research agent...", which leads with machinery.
2. **Say why it matters.** This takes another 1-2 sentences.
3. **List learning objectives.** Give 2-4 bullet points under "By the end of this cookbook, you'll be able to...". Use action verbs such as Build, Implement or Deploy, be specific about capabilities, and include context or constraints.
4. **Mention broader applications if useful.** One sentence is allowed, and it is optional.
5. **State Required Knowledge.** Name the technical skills needed. The skill says cookbooks are not pure tutorials: they assume basic technical skills and API familiarity, state prerequisites clearly, and point users to the Academy to learn more.
6. **State Required Tools.** Give the Python version and the API keys, with links.
7. **Add Recommended background.** This is optional background that helps the reader.
8. **Write the Setup step by step, with explanations.** Use `%%capture` on pip installs to suppress their output, use `dotenv.load_dotenv()` and not `os.environ`, and define a `MODEL` constant at the top.